Billing accounts in Claude for government are set up by Anthropic. A billing account funds the organizations linked to it, and more than one organization can share the same account. The rule in the other direction is strict: each organization must be linked to exactly one billing account, so an organization can't have two and can't have none.